# Annotated listing: a study-helper chat that summarizes itself

This Python function runs one turn of a study-helper chat on `claude-opus-5-6`. It uses on-demand compaction, a Claude API beta in which the application asks for a signed summary block to replace the history.

```python
def take_turn(client, history, question, more_turns):
    history.append({"role": "user", "content": question})
    response = client.beta.messages.create(
        model="claude-opus-5-6", max_tokens=8192, system=SYSTEM,
        betas=["compact-2026-09-04"], messages=history,
    )
    history.append({"role": "assistant", "content": response.content})
    conversation_tokens = response.usage.input_tokens + response.usage.output_tokens  # (1)
    if conversation_tokens > COMPACT_AT_TOKENS and more_turns:  # (2)
        summary = client.beta.messages.create(
            model="claude-opus-5-6", max_tokens=16000, system=SYSTEM,  # (3)
            betas=["compact-2026-09-04"], messages=history,
            compaction={"type": "summarize"},
        )
        if summary.stop_reason == "compaction":  # (4)
            history = [{"role": "assistant", "content": summary.content}]  # (5)
    return history
```

1. Output tokens are counted because the reply becomes input on the next request. With prompt caching, add `cache_read_input_tokens` and `cache_creation_input_tokens` too.
2. Anthropic's sample sets `COMPACT_AT_TOKENS` to 2,000 only so that a brief conversation compacts. Production code picks a number near its input budget and below the context window, since the history has to fit that window when compaction is requested.
3. Model, `system` and beta match the ordinary turn. Claude Opus 5.6 writes lengthy summaries and needs at least 16,000 tokens here; at `xhigh` or `max` effort, allow 64,000 or more and stream. Before changing models, call the Models API with the beta header and read `capabilities.compaction`.
4. The stop reason is tested before the block is touched. Without a summary, the history is returned intact and the next turn tries again.
5. `summary.content` passes straight through `client.beta.messages`. Code that calls `client.messages` and serializes blocks itself should use `to_dict()` or `model_dump(exclude_none=True)`, because bare `model_dump()` inserts `citations: null` and `text: null` and the block is rejected.